**PostModelSwitch hook event in Claude Code**

PostModelSwitch is a Claude Code hook event that runs after the session's model changes. It requires Claude Code v2.1.251 or later. Because the new model is already in place by the time it fires, a PostModelSwitch hook has no way to block the change. Its purpose is to hand Claude model-specific guidance without editing every CLAUDE.md file, for example an organization-wide instruction that applies only on certain models.